**`/simplify` in Claude Code**

`/simplify` was narrowed in Claude Code 2.1.154 (May 28, 2026) to a cleanup-only review. It examined four things (reuse, simplification, efficiency, and altitude) and then applied the fixes. Before that version, the command had run the full bug-hunting review of `/code-review --fix`, which it no longer did afterward.

```text
/simplify
```